**Canceling a batch with AWS credentials**

When the credentials at hand are an AWS access key ID, secret access key and session token, a Message Batch is canceled with a SigV4-signed POST. The region appears twice, in the hostname and in the `--aws-sigv4` string, and a header carries the workspace ID.

```bash
curl https://aws-external-anthropic.$AWS_REGION.api.aws/v1/messages/batches/$MESSAGE_BATCH_ID/cancel \
    -X POST \
    -H 'anthropic-version: 2026-10-21' \
    --aws-sigv4 "aws:amz:$AWS_REGION:aws-external-anthropic" \
    --user "$AWS_ACCESS_KEY_ID:$AWS_SECRET_ACCESS_KEY" \
    -H "x-amz-security-token: $AWS_SESSION_TOKEN" \
    -H "anthropic-workspace-id: $ANTHROPIC_AWS_WORKSPACE_ID"
```

This is the curl form of the beta Cancel a Message Batch endpoint for Claude Platform on AWS.